`read_timeout_seconds` is an argument of `ClientSession` in the Python `mcp` package that puts a timeout on the Model Context Protocol (MCP) client session. In a Claude Managed Agents (beta) self-hosted worker that serves MCP tools as custom tools, the timeout turns a hung tool call into an error result instead of a stalled call. This example passes 60 seconds, with `read` and `write` taken from `streamable_http_client`:

```python
from datetime import timedelta
from mcp import ClientSession

ClientSession(read, write, read_timeout_seconds=timedelta(seconds=60))
```